**Q: An MCP tool call in Claude Code died with ECONNRESET. The tool creates tickets. A failed call means nothing happened, so I can just retry, right?**

Don't assume that. The messages `closed (ECONNRESET) before tool "<tool>" answered` and `failed with a TLS error (EPROTO) before tool "<tool>" answered` say that the connection to the MCP (Model Context Protocol) server broke before an answer arrived. They don't say that the tool never ran. For either one, check whether the tool call ran before you retry it. In your case, look in the ticket system for the new ticket. If it already exists, a retry could create a duplicate. If it doesn't exist, go ahead and make the call again.